Claude Opus 4.8 has January 2026 as both its reliable knowledge cutoff and its training data cutoff. A reliable knowledge cutoff is the date through which a model's knowledge is most extensive and reliable. Every model in the current Claude lineup has a later one. Claude Fable 5.2 and Claude Haiku 5.5 extend to June 2026, while Claude Opus 5.6 and Claude Sonnet 5.6 extend to October 2026.